**To make parsing easy I tell Claude "reply with JSON and nothing else." Will that interfere with citations from my search results, and is there a magic phrase to trigger them?**

It can interfere. On models that support `search_result` blocks, such as `claude-opus-5-6`, a prompt asking for only JSON may produce a response with few citations or none at all.

As for the phrase, none exists and none is needed. With `"citations": {"enabled": true}` set on your `search_result` blocks, you simply ask your question, for example "How do I configure the timeout settings?" Citations then appear on the text blocks of the response that draw on the content you provided. If citations go missing, check the `enabled` flag and check whether the prompt demands JSON-only output.